**`type` as the discriminator of the `configs` union**

`type` (`Type` in C# and Go) is the field that distinguishes members of the union the SDKs use for toolset `configs` entries in Claude Managed Agents (beta). The union has one member for each built-in tool. In an SDK that takes typed values rather than plain dictionaries or hashes, the element type of `configs` (`Configs` in C# and Go) is that union itself, and you build each entry from the member type belonging to its tool.